**Finance vetoed Claude Opus 5 because it costs more per fix than Claude Opus 4.8. Any counterargument?**

That comparison holds at default settings only. On Anthropic's 478-problem subset of the SWE-bench Pro coding benchmark, Claude Opus 5 at its default effort did cost 21% more per solved task than Claude Opus 4.8. Turning the effort level down changed the outcome: Claude Opus 5 at `low` outscored Claude Opus 4.8's default on that benchmark for about 30% of Opus 4.8's cost per solved task, priced as a customer is billed. The evidence has limits. The `low` figure comes from one run on August 4, 2026, the Opus 4.8 figure also comes from one run, and both cover this benchmark alone. A trial on your own coding tasks would make the stronger case.